**The plugin's `created_by` matches our pipeline's API key, so it's ours and safe to auto-delete from Claude Enterprise, correct?**

Not yet. A delete in the Claude Enterprise Plugins API permanently removes every version, including ones other people added. So check each version's `created_by` too, reading every page of `GET /v1/organizations/plugins/{plugin_id}/versions`. The plugin and all its versions must show an `api_actor` with the `api_key_id` of one of your pipeline's keys:

```json
{ "type": "api_actor", "api_key_id": "apikey_01Nq9vN6rT2zH7uW4bX5mR8s" }
```

If any value differs, including `null`, don't delete automatically. The inventory also includes plugins that members and administrators add in claude.ai, so never delete one merely because your pipeline doesn't recognize it.